A context-limit reassurance is a three-sentence prompt addition for Claude Fable 5, meant for harnesses that must display a context-budget count (such as remaining tokens) to the model:

```text
You have ample context remaining. Do not stop, summarize, or suggest a new session on account of context limits. Continue the work.
```

It helps with a rare tendency in very long sessions, where Claude Fable 5 proposes a new session, offers a handoff summary or trims its work. Not showing the count at all is preferred where possible.